**One empty turn among many readable ones**

A local session, run on a user's machine in a Claude Enterprise organization, can be readable throughout except for a turn or two. One possible explanation is that Anthropic's data-handling policies keep that content from the Compliance API, which can affect individual turns or a whole session. Concluding that nothing was stored would go beyond the evidence, because the transcript states only that content for the turn is unavailable. The `provenance.reason` that reports this state is `not_captured`.